Running the Chat SDK × Claude Managed Agents research analyst in Slack does not require doing the port by hand, because a deployable template exists. Deploying it with Vercel walks through creating a Slack app and a Redis store before prompting for `ANTHROPIC_API_KEY`, `CLAUDE_AGENT_ID` and `CLAUDE_ENVIRONMENT_ID`. The Claude Console supplies those values; for the agent and environment IDs, the template's setup script is another option. The template lives on GitHub as `vercel-labs/cma-chat-sdk`.